A retired engineer who volunteers at a senior center plans a first session on talking to AI models. He wonders which topics Anthropic considered suitable for complete newcomers.

The table of contents of Anthropic's Prompt Engineering Interactive Tutorial shows its choice. The Beginner level has three chapters, each with a lesson and a set of exercises:

- Chapter 1: Basic Prompt Structure
- Chapter 2: Being Clear and Direct
- Chapter 3: Assigning Roles

Since the course is meant to be taken in chapter order, structure comes first, clarity second and roles third, before the Intermediate level begins at Chapter 4. He can borrow that sequence as an outline for his session. The tutorial itself, at `anthropics/prompt-eng-interactive-tutorial` on GitHub, is no longer maintained because it was written for models that have been retired.